**From a callback code to an ID token**

A checked callback gives the back end only a code, so one more request is needed in Sign in with Claude (beta). The back end POSTs JSON with `grant_type` set to `authorization_code`, plus `code`, `code_verifier`, `redirect_uri` and `client_id`. It authenticates with `client_assertion`, a short-lived JWT, and `client_assertion_type` set to `urn:ietf:params:oauth:client-assertion-type:jwt-bearer`. A public client omits those two fields, and an app with a client secret sends `client_secret` in their place. The browser never handles the resulting ID token. An authentication library might drop security checks when this call replaces its own. The request goes to the token endpoint, `https://auth.claude.com/v1/oauth/token`.